**Questions and answers: availability of `role: "system"` entries in Claude API `messages`**

*What is the feature?* The Claude API accepts `{"role": "system", "content": "..."}` inside the `messages` array as a mid-conversation system message, which carries an operator instruction that arrives after a conversation has started.

*Which models accept it?* By family: Claude Opus 4.8, Claude Opus 5, Claude Opus 5.5 and Claude Opus 5.6; Claude Fable 5, Claude Fable 5.1 and Claude Fable 5.2; Claude Mythos 5, Claude Mythos 5.1 and Claude Mythos 5.2; Claude Sonnet 5.5 and Claude Sonnet 5.6; and Claude Haiku 5.5.

*Is a beta header required?* No.

*What about Claude Sonnet 5?* The feature is unavailable there, and the top-level `system` field takes its place.

*Can my code send one and fall back when the call fails?* It should not. Support varies with the platform as well as the model, so look at the model ID and the platform before building the request and choose then. Catching an error is the wrong way to detect support.

*What do I send where support is missing?* Put the instruction in a `<system-reminder>` block, meaning operator text embedded in a user turn. It caches the same way as a system entry. Its weakness is trust: anything able to write to user-visible input can forge such text.

*Can I open the conversation with a system entry?* No. A `role: "system"` message is not allowed as `messages[0]`, even on a supported model. The initial prompt belongs in top-level `system`.